A two-person startup is building a file browser for team documents kept in Zoom. Noor, one of the founders, wants it to create files, show and edit their details, list what sits under a file, and delete files.

The Zoom Docs File Management endpoints do these jobs. In `granular-scopes.md`, the scope reference of the Zoom plugin for Claude in Anthropic's knowledge-work-plugins repository, each endpoint lists two OAuth scopes (permission strings), one plain and one ending in `:admin`:

```
Create a new file            docs:write:file          docs:write:file:admin
Modify metadata of a file    docs:update:file         docs:update:file:admin
Get metadata of a file       docs:read:file           docs:read:file:admin
List all children of a file  docs:read:list_children  docs:read:list_children:admin
Delete a file                docs:delete:file         docs:delete:file:admin
```

Noor notes that listing children has its own scope name, distinct from the one for reading metadata, so her browser's permission list must account for all five rows.